The workspace administrator at a logistics company wants Claude to choose models for employees automatically. She has limited which models and effort levels some roles may use, and she wants to know what happens to those limits.

The feature she needs is the model router (Auto), in beta for Enterprise plan organizations in unified Claude. To enable it:

1. Find "Auto model for unified Chat and Cowork."
2. Choose "Default for whole organization," or choose "Default for specific roles" and select custom roles.
3. Save the changes.

Her limits are affected. Turning on Auto gives members access to Haiku 5.5, Sonnet 5.5, and Opus 5.5 in the unified Claude experience, overriding model and effort entitlements on those three models for the role or organization. Other models keep their entitlements, and so does Claude Code.